**A final message that makes sense to someone who stepped away**

A developer pairing with an agent may leave the desk and read nothing but the last reply. That reply has to cover findings, actions and next steps by itself, whereas Claude Fable 5.1 by default may describe only its final step. A short system prompt instruction asks for that recap, plus an opening line and brief notes along the way:

```text
Before you start, say in a line what you're about to do; brief updates while you work help the user follow along. Close with a short recap that stands on its own — what you found, what you did, and what's next — so a reader who only sees the last message has the full picture.
```